**Using an AWS client? Check your `X-Api-Key` readers as well**

Code that inspects `X-Api-Key` on traffic from an Anthropic SDK AWS client needs the same update as for the standard client once you reach Claude API version `2026-10-21`: the key now arrives as `Authorization: Bearer`. That covers keys in `ANTHROPIC_AWS_API_KEY` and keys given to `AnthropicAWS` (`api_key`, Python), `@anthropic-ai/aws-sdk` (`apiKey`, TypeScript), `aws.ClientConfig` (`APIKey`, Go), `Anthropic\Aws\Client` (`apiKey`, PHP), or `Anthropic::AWSClient` (`api_key:`, Ruby). C# changes with the `Anthropic.Aws` release that depends on v13, where the option is `ApiKey` in `AwsClientOptions`.